Competitor mention filtering is a guardrail that a developer can implement for a Claude customer support chatbot. With the filter in place, the chatbot does not mention any competitor's products or services, and the purpose is to maintain brand focus. Anthropic lists this under "avoid mentioning competitors," one of the additional steps that strengthen input and output guardrails when a chatbot is deployed for customer service.